Prompts and surrounding scaffolding tuned for Claude Opus 4.8 may not carry over unchanged to a newer model with different habits. That is the situation when moving to Claude Fable 5, which has several behavioral differences from Claude Opus 4.8. Two kinds of work follow. One is revising prompts or scaffolding where the changed behavior calls for it. The other is asking, for each instruction, tool, and guardrail, whether it remains necessary now that Claude Fable 5 is more capable.